**`EVAL_*` variables**

`EVAL_*` variables are environment variables that reach a `claude plugin eval` run (Claude Code v2.1.269 or later). Most of your shell environment is withheld, and apart from `EVAL_*` only an allowlist gets through: basics such as `PATH` and locale, proxy and certificate settings, the variables that select and authenticate your model provider, and most `ANTHROPIC_*` and `CLAUDE_CODE_*` configuration. To pass the plugin anything else, such as a toolchain setting, export it as an `EVAL_*` variable.